**Clearing OAuth in the MCP Inspector also revokes the grant**

When you clear a Model Context Protocol server's OAuth state from the MCP Inspector web client or TUI, the effect reaches past the stored tokens: the grant is revoked at the authorization server as well, using RFC 7009 token revocation. To clear the Inspector's state while leaving the grant in place, turn off that server's **Revoke tokens on clear** setting before clearing.